**`CCR_FORCE_BUNDLE`**

Setting `CCR_FORCE_BUNDLE` to `1` lets you send a repository to a Claude Code cloud session as a local bundle:

```
CCR_FORCE_BUNDLE=1
```

This is the route for GitLab, Bitbucket, and other non-GitHub repositories, since repository cloning in Anthropic-hosted environments requires GitHub. The limitation is on the way back: the cloud session can't push its results to that non-GitHub remote. Pull request creation from a cloud session also requires GitHub.